**Q: We run a lot of our email on Resend. I assume I'd need one integration for sending, another for contacts and another for domains before an AI agent could handle it all. Is that right?**

No. According to its listing in the Claude marketplace, Resend's connector is an MCP server that gives an AI agent native access to the full Resend platform through a single integration. Sending, contacts and domains all sit behind that one connector, along with templates, broadcasts, automations, webhooks and logs. Resend says the connector lets you manage all aspects of your email infrastructure using natural language, so you describe the task in ordinary words and the agent works through the connector's tools.